Copying constructor arguments from a working web agent into a new desktop agent, a developer at a sign-making shop pauses at `url_policy`. Which of these options make sense when Claude is operating vinyl-cutter software?

The desktop class in Claude's Python and TypeScript SDKs is `BetaAbstractComputerToolset20260801`, the beta class for the computer use tool. It takes three options, passed just as they are for the browser toolset class:

* `configs`, the per-tool settings. Each tool you implement is on by default.
* `confirm`, a callable that approves or refuses calls.
* `tool_configs` (TypeScript: `toolConfigs`).

Three things are browser-only: the URL policy, the file policy, and the state report. The computer class has none of them, so the `url_policy` line stays behind. If the driver implements `type`, `key`, or `hold_key`, it needs `confirm` unless `configs` turns those tools off.